**Q: I usually only remember a client's name, or sometimes the short code for a matter. Can Claude still find it in Consilio through the Aurora connector, and what can it do from there?**

Yes, either one works. Aurora, a read-only connector for Consilio data in the Claude marketplace, lets a user ask Claude to find a Consilio matter by client or by alpha-code.

Finding the matter is one of three requests that Aurora's listing describes. The second is listing the workspaces inside that matter. The third is running a full-text search across documents. A user might name the client, ask Claude which workspaces the matter holds, and then ask for documents that contain a particular phrase. All three are lookups, since Aurora is read-only.